**Q: Eval for a Claude app. Refusals, crashes and wrong answers all score 0. Fine to average?**

Averaging them hides what went wrong. A safety refusal is not a capability failure. An attempt killed by the harness, the code running the eval, is neither a refusal nor a capability failure.

Record a failure class on every attempt, using four categories:

- refusal
- harness-or-serving error
- timeout
- genuine failure

When reporting, list refusal-zeros (zeros caused by a refusal) separately from capability-zeros (zeros where the app really missed the task). With classes recorded per attempt, you can see how many zeros reflect missing capability and how many came from another cause, which a single blended rate conceals.